# How to Hand Over Context in the doc-coauthoring Skill

Writers who accept the workflow of Anthropic's doc-coauthoring skill spend its first stage, Context Gathering, passing what they know to Claude. These steps describe the writer's side.

**1. Dump everything, unsorted.** After the initial questions, the skill has Claude invite an "info dump" that you need not organize. Cover the project background, related team discussions or shared documents, why alternative solutions aren't being used, timeline pressures, technical architecture or dependencies, stakeholder concerns, and organizational context such as team dynamics, past incidents and politics.

**2. Pick a delivery method.** You can write stream-of-consciousness, point to team channels or threads, or link shared documents.

**3. Check what Claude can reach.** If integrations such as Slack, Teams, Google Drive, SharePoint or other MCP servers are available, Claude is told to mention that they can pull in context directly. With none detected in Claude.ai or the Claude app, it should suggest enabling connectors in Claude settings. For a channel or document it can't access, expect an explanation and two options: enable connectors or paste the content.

**4. Have images ready when editing an existing shared document.** The skill has Claude read the document's current state through an integration and look for images without alt-text (descriptive text for an image). Its stated reason is that Claude won't be able to see those images when others use it to understand the doc. If you want alt-text generated, paste each image into the chat.

**5. Answer the follow-up questions.** After your dump, Claude is to produce 5-10 numbered questions based on gaps. A shorthand reply works:

```
1: yes, 2: see #channel, 3: no because backwards compat
```

Linking more docs, pointing to channels or continuing the dump is also accepted.